# Timeline of a Customer Page Using the Zoom Cobrowse SDK

This sequence follows `support.html`, the customer page in the Zoom plugin's customer support co-browsing guide (anthropics/knowledge-work-plugins). Co-browsing lets a support agent view the customer's browser in real time.

**Page load.** A loader snippet in the head injects the script `https://us01-zcb.zoom.us/static/resource/sdk/${ZOOM_SDK_KEY}/js/2.13.2` and makes the global `ZoomCobrowseSDK` available.

**Initialization.** The page calls `ZoomCobrowseSDK.init` with a `settings` object (annotation and masking options) and a callback, which receives `{ success, session, error }`. On success, the `session` is saved in `sessionRef` and two listeners are attached.

```javascript
ZoomCobrowseSDK.init(settings, function({ success, session, error }) {
  if (success) {
    sessionRef = session;

    session.on("pincode_updated", (payload) => {
      document.getElementById("pin-code").innerText = payload.pincode;
      document.getElementById("pin-display").style.display = "block";
    });

    session.on("agent_joined", () => {
      showNotification("Agent is now viewing your screen");
    });
  }
});
```

**The click.** When the customer presses "Get Support Help", the page POSTs `role: 1` and the case ID to `/cobrowse-token` on the developer's auth server, then starts the session with the token that comes back.

```javascript
document.getElementById("start-cobrowse").addEventListener("click", async () => {
  const caseId = getCurrentCaseId();
  const response = await fetch("/cobrowse-token", {
    method: "POST",
    headers: { "Content-Type": "application/json" },
    body: JSON.stringify({
      role: 1,
      userId: "customer_" + Date.now(),
      userName: "Customer",
      caseId: caseId
    })
  });
  const { token } = await response.json();
  sessionRef.start({ sdkToken: token });
});
```

**The PIN.** On `pincode_updated`, the page writes `payload.pincode` into view and reveals the hidden PIN panel. This is the code that the customer shares with the agent.

**The agent arrives.** On `agent_joined`, the customer sees a notice that the agent is now viewing the screen.